Live dashboards in the Claude for Manufacturing plugin are static HTML pages. The skill reads the stored records, computes every figure in code and bakes the resulting numbers into the HTML it publishes. When someone opens the page, it makes no call to the artifact's database. The plugin gives three reasons: the page opens without a consent prompt, it works for anyone it is later shared with, and the figures block, which lists the computation behind each number, still covers every number shown.